**Q: Zoom Video SDK, Linux. How do I join a password-protected session, and what's 3008 vs 3009?**

Set the password on the session context. The "Common Issues and Solutions" guide in the Zoom plugin, a partner-built Claude plugin in the anthropics/knowledge-work-plugins repository, shows the `sessionPassword` field for a session that requires one:

```cpp
session_context.sessionPassword = "password";
```

The two codes describe different password problems. Error 3008, named Session_Need_Password, means that the session requires a password, and setting `session_context.sessionPassword` is the guide's solution for that case. Error 3009, named Session_Password_Wrong, means that the password is wrong, so the value you assigned needs correcting.